**`ZOOM_API_KEY`, `ZOOM_API_SECRET` and `generateJWT()` in Zoom Scribe**

`ZOOM_API_KEY` and `ZOOM_API_SECRET` are the credential names used by Zoom's official zoom/scribe-quickstart sample:

```
ZOOM_API_KEY
ZOOM_API_SECRET
```

The Scribe samples validation in the Zoom plugin for Claude records this naming. Among the implementation details it takes from the sample, it finds it practical to keep a single `generateJWT()` helper and to inject the bearer token per request.